An admin machine still on OpenSSL 1.1.1 can issue the server certificate for an MCP tunnel deployed without programmatic access (MCP tunnels are in research preview on Claude Platform). Start from an RSA 2048 CSR whose subject is `/CN=${TUNNEL_DOMAIN}`, then have the CA sign it:

```bash
openssl x509 -req -in /tmp/server.csr -CA data/ca.crt -CAkey data/ca.key -CAcreateserial -out data/tls.crt -days 90 -extfile data/tls.ext
```

Because `-copy_extensions` demands OpenSSL 3.0 or newer, the 90-day certificate gets its extensions through `-extfile`.